A wedding photographer uses Claude Code on her Mac to tidy scratch folders on a thumb drive mounted at `/Volumes/USB`. Claude Code keeps stopping to ask her about paths on that drive. She added a variable to the `env` block of her `settings.json` to silence it, and nothing changed.

What she sees is Claude Code's mounted drive prompt, which applies to paths such as `/Volumes/USB`. The environment variable `CLAUDE_CODE_DISABLE_MOUNTED_DRIVE_RM_PROMPT`, set to `1`, turns it off in Claude Code v2.1.304 or later. Her attempt failed because Claude Code ignores this variable in a settings `env` block. It has to be set in the environment that launches Claude Code:

```bash
export CLAUDE_CODE_DISABLE_MOUNTED_DRIVE_RM_PROMPT=1
claude
```

To have it in every session, she adds the `export` line to `~/.zshrc`.